**`OpenTelemetry = false` and `ANTHROPIC_OPEN_TELEMETRY`**

The client setting `OpenTelemetry` and the variable `ANTHROPIC_OPEN_TELEMETRY` each switch off the native OpenTelemetry tracing of the Anthropic C# SDK, a feature that the Anthropic.Bedrock package gained in version 0.14.0 on 2026-10-14. Either one is enough. Initialize the client with this value:

```csharp
OpenTelemetry = false
```

Alternatively, set the variable:

```
ANTHROPIC_OPEN_TELEMETRY=false
```